**Why an early unpause can trigger unrequested work**

An agent that replies to an old message, or a worker that executes an open tool call without any client message, can be the result of lifting a pause too soon on a self-hosted Claude Managed Agents server. Avoid it by retrieving the agent until `status.type` has moved from `pausing` to `paused`, and only then unpausing. Expect two kinds of call to possibly remain open even then: those awaiting approval and custom tool calls.